A data engineer inherits a reporting pipeline that pulls Claude token and spending figures, and he wants to know which of its calls point at endpoints flagged as older. In the beta organization Analytics API on the Claude platform, four token-usage and cost report endpoints are marked Legacy:

```
GET /v1/organizations/analytics/usage_report
GET /v1/organizations/analytics/user_usage_report
GET /v1/organizations/analytics/cost_report
GET /v1/organizations/analytics/user_cost_report
```

In order, they return token usage over time, per-user token usage, cost in USD over time, and per-user cost in USD, each across a date range. He can search the pipeline for these four paths and flag every match. A call to `GET /v1/organizations/analytics/cost`, named Get Cost By Dimension, stays off his list: it returns USD cost broken out by dimension and has no Legacy label.